**Encoding `allowedPluginMarketplaces` on macOS and Windows**

`allowedPluginMarketplaces`, the Claude Desktop on 3P setting that lists an organization's plugin marketplaces, is a JSON array. When it's placed in a macOS profile or in the Windows registry, the array must be encoded as a string. Windows adds a second rule: write the value to the registry hive that holds the rest of the configuration. The app ignores user policy whenever machine policy is present.